A bootcamp instructor, Beatriz, collects Claude Code telemetry from her lab machines. She wants to see whether students approve actions one at a time or approve them for good, and how often her own scripts decided instead.

The `source` attribute of the OpenTelemetry event `claude_code.tool_decision` separates these cases:

- `"hook"`: a `PreToolUse` or `PermissionRequest` hook returned the decision.
- `"user_permanent"`: the user chose a "Yes, and don't ask again" option at a permission prompt, which saves an allow rule to their personal settings.
- `"user_temporary"`: the user chose "Yes" for a one-time approval, or chose an option granting access for the rest of the session on a file edit or read prompt.

Both user values are treated as accepts. Since `"user_temporary"` also covers those rest-of-session grants, Beatriz can't read every such event as a single-use approval.